# Checking which servers have saved MCP Inspector logins

To find out which MCP server URLs have saved OAuth state, and where the state file lives, you do not need to open a connection. The MCP Inspector CLI can output two fields, `storedServerUrls` and `oauthStatePath`, and quit right after, making no attempt to connect. Request that output with the `--list-stored-auth` flag.

```bash
mcp-inspector --cli --list-stored-auth
```